**Q: I heard that in Agent Battle the agent finds diamonds even when you leave the prompt blank. True? Then what's the contest about?**

True, according to the README of Anthropic's Agent Battle workshop, which does not name a model version. It says the bot starts at y=-40 with an iron pickaxe and spare materials, and that Claude gets diamonds even with an empty `system` prompt because it knows Minecraft.

The competition is therefore about efficiency: more diamonds per token in a 5-minute run. The README names three weaknesses in the default agent. It chats too much, it polls state redundantly, and it doesn't relocate after veins. A tuned `system` prompt, written in the `AGENT = dict(...)` block of `my_agent.py`, fixes those.